**I'm a new admin on our Claude Enterprise plan and someone asked me to pull a smart report. What do I have to choose, and will I get it right away?**

You make four choices, and the result takes a few hours. For a Claude smart report, the admin picks a team, a time range of up to 28 days, the products to include, and any questions the report should answer. The products on offer are chat, Claude Code and Cowork. For example, you could select one team, the last 14 days, and Claude Code plus Cowork. A 60-day range would exceed the 28-day limit. These are the terms of the beta Anthropic announced on September 10, 2026, and an Owner has to turn the feature on first.